`ANTHROPIC_BASE_URL` overrides the host for the Anthropic CLI (`ant`) in general, as does its flag form `--base-url`, but neither is used when `ant` runs against Claude Platform on AWS. That platform, available from `ant` 1.42.0 (with a newer version needed for `ant apply`), has its own override for the gateway URL. Set `ANTHROPIC_AWS_BASE_URL` or pass `--aws-base-url`:

```sh
export ANTHROPIC_AWS_BASE_URL="<gateway-url>"
```